Playlists at a community radio station are text files that the staff call "shows", and the existing code passes around a field named `show_file`. The developer would like Claude's edit requests to use that same field name and looks for a place to redefine the inputs.

Claude's text editor tool on Claude Platform offers no such place. With other tools, the developer supplies an input schema, the description of the fields that a call may carry. Here the schema is built into Claude's model and can't be modified. For Claude 4 and later models the tool is declared as:

```json
{"type": "text_editor_20250728", "name": "str_replace_based_edit_tool"}
```

Calls therefore arrive with the fixed names: `command` and `path`, plus fields such as `old_str` and `new_str` for a replacement. The station's own handler, which performs the file work, reads `path` and hands that value to the code that expects `show_file`.